**Writing the on-call runbook for our MCP tunnel in Claude Enterprise. Does CA expiry belong in it, or does the setup component take care of that?**

Put it in the runbook, whichever certificate option you use. Replacing the certificate authority (CA) in time is your task with a setup token, with your own CA and with your own server certificate.

It helps to list the two certificates separately. The server certificate is renewed by the tunnel stack's setup component under the setup token and "your own CA" options, and by you if you issued it. The CA has no such split. Even under the setup token option, where the setup component created the CA, you track its expiry and replace it before the deadline.